A price-comparison site for camping gear has an agent check many product listings at once. Before shipping a Stop button, the developer wants to know whether all that in-flight work keeps going in the background afterward.

The answer depends on whether the Claude Managed Agents (beta) session has async tools. In a session with async tools, the agent calls its tools from scripts that it writes. Sending a `user.interrupt` event stops the agent and also ends the unfinished scripts on the threads that the interrupt reaches, closing the calls those scripts made. With the Python SDK:

```python
client.beta.sessions.events.send(session.id, events=[{"type": "user.interrupt"}])
```

The cleanup covers the threads the interrupt reaches, so the site's interface shouldn't promise more than that. Workflow runs behave differently: an interrupt ends none of the open runs. The send call also returns once the event is queued, before the interrupt is necessarily applied.